**Q: We serve Claude through a cloud platform, and in one product users never type prompts. Do we just follow the standard steps for customers applying for ZDR?**

A: Not straight away, because both situations take a different route from the standard path where end customers apply to Anthropic for zero data retention (ZDR) on Covered Models. Vendors on a cloud platform should first read "If you use a cloud platform." Vendors whose end users can't direct or prompt the model should first read "If your end users can't direct or prompt the model." A vendor that checks and marks end customers itself follows "Check which end customers are eligible" instead. A customer that also wants Enterprise Frontier Safeguards uses the application path for ZDR and a separate onboarding, "Onboard a customer who applies to Anthropic," for Enterprise Frontier Safeguards.